Late on a Friday, a sales analyst tags Claude in Slack for a pipeline summary and gets a reply that the work can't go ahead. She isn't sure whether to wait or to chase someone for more budget.

The wording of the reply tells her which. Claude Tag, which works in Slack channels on Team and Enterprise plans, can stop for two separate reasons. When work would cross a spend limit, the monthly cap on what it draws from the organization's usage balance, it declines and says so in the thread. The analyst can then ask an Owner to raise the limit or add to the usage balance.

A throughput limit is a different control that can also pause work. In that case the reply names a short wait, and waiting is the answer: raising the spend limit doesn't clear a throughput limit.